**Who else benefits from specified disclaimers and liability limits**

Specified disclaimers and limitations of liability in Anthropic's Consumer Terms of Service are intended to benefit certain third parties. Anthropic clarified this point in the update that took effect on April 15, 2024. The intended third-party beneficiaries are a group that includes Anthropic's affiliates, licensors, distributors, and service providers, and the terms refer to that group as "Providers."